**Q: Is there a single off switch for Enterprise Frontier Safeguards per customer, or does it take several steps?**

It usually takes two steps. On Claude Platform, a platform ends Enterprise Frontier Safeguards (EFS) for a customer by first moving that customer's traffic off EFS and then removing the eligibility mark from the customer's user profile. The mark appears as **EFS eligible** in the Claude Console.

The second step has an exception. If you will serve the customer with zero data retention (ZDR), leave the mark on the profile and only move the traffic.

Deleting the user profile removes the mark too, so a platform that deletes the profile doesn't need to remove the mark separately.